An interior-design moodboard app plans an account page with a small logo for the login provider: one for Google, one for Apple, one for Microsoft. The developer looks in the Claude login token for a provider name and finds a short code, or sometimes nothing.

Signing in with Claude (a Beta Service on Claude Platform) describes how the person signed in to Claude with the ID token's `amr` claim, an array with one value. `fed` means Google, Apple, Microsoft, or single sign-on, so it can't separate those providers. `otp` means an emailed sign-in link, a sign-in code, or an organization invite link. For any other method the claim is absent, and an ID token from a refresh omits it too.

The page can show two labels, one for `fed` and one for `otp`, plus a neutral fallback for a missing `amr`.